**`InitParam` (`tagInitParam`)**

`InitParam` is a structure of the Zoom Meeting SDK for Windows, declared as `tagInitParam`. As shown by the partner-built Zoom plugin in Anthropic's knowledge-work-plugins repository, it includes the web domain, a support URL, a language ID, raw data options and config options. Its string fields have the type `const wchar_t*`. This excerpt leaves out the logging and crash dump fields:

```cpp
const wchar_t* strWebDomain;        // "https://zoom.us"
const wchar_t* strSupportUrl;       // Support URL
SDK_LANGUAGE_ID emLanguageID;       // LANGUAGE_English, etc.
RawDataOptions rawdataOpts;         // Raw data options
ConfigurableOptions obConfigOpts;   // Config options
```